The scope of the daily check in risk detection, a feature of self-hosted Claude Managed Agents, includes changed sessions as well as new ones. So a session that one check has already reviewed comes back into scope if it changes afterward, and the next daily check reviews it. That review calls Claude Haiku 5.5 through the server's inference provider, which bills the call.